On Claude Models on Google Cloud (Anthropic managed), data is retained under the policy that governs the first-party Claude API, and Anthropic is the data processor. Zero data retention (ZDR, referring to Legacy ZDR) keeps prompts and responses from being stored at rest once the response is returned, apart from what law or misuse prevention requires, and it is available there on request. HIPAA readiness, under which data can be retained with safeguards for protected health information (PHI), is offered as well and has requirements documented for this platform.